Why a case received its grade can be read right next to the grade, as long as the case is outside the held-out test split. For a test case, the reader finds a link to the judge explanation file instead of its text, since the session that proposes changes to the Claude app must not see it. An extra results page for an eval hillclimb (improvement in scored rounds), built in addition to `report.html`, handles grader reasoning in this way.